**Q: I'm new to skill-creator and just ran a blind comparison between two versions of my skill. What kind of feedback is the Post-hoc Analyzer supposed to give me? I'm hoping for more than "the instructions were unclear."**

That phrase is exactly what the guidelines rule out. The Post-hoc Analyzer in Anthropic's skill-creator plugin, the agent that explains why one skill won a blind comparison, is told to be specific: it should quote from the skills and the execution transcripts rather than just say "instructions were unclear". It is also told to be actionable, so each suggestion should be a concrete change and not vague advice. The target of the feedback is the skill. Its stated goal is to improve the losing skill, not to critique the agent that ran it.